**Finding the work that could make or save the most money**

Claude Code can launch a cloud session to identify which work could earn or save you the most money, and you may supply an area or idea as an optional argument. The command is `/big-bets [area or idea]`. Versions earlier than v2.1.354 don't meet its requirement. Because the rollout is gradual, it may be missing from your `/` menu even on a recent version.